A service's code, its design documents, its issues in Jira, and historical context on its intended function and what it interacts with can all be fed to frontier models during security reviews and threat modeling at Uber. Taking in such additional context over long time horizons, and producing very specific outputs as a result, is the big difference between prior models and the frontier models of October 2026, according to Uber's Chief Information Security Officer, Philip Martin, who spoke with Anthropic in an interview dated October 13, 2026.